**Q: Where does the ip-legal cease-desist skill look to work out who an accused company really is and how large it is?**

For identity, the `/ip-legal:cease-desist` skill in Anthropic's claude-for-legal repository collects the exact corporate name, state or country of formation, registered agent and any `d/b/a` aliases. It draws on USPTO and EUIPO ownership records, state Secretary of State business searches, and public company filings if there are any. An unconfirmed source gets the flag `[SME VERIFY]`. For size, it gathers approximate headcount, revenue band if publicly known, funding for a startup, and the parent company for a subsidiary, from public sources such as LinkedIn headcount, press, Crunchbase and SEC filings. If size can't be determined, the skill says to flag that honestly.